**Q: Enterprise Grid channel, stored under the Grid's ID. Who decides how Claude Tag participates there?**

Possibly the people in Slack, not your API calls. The setting in question is `reply_mode`, shown in claude.ai as **How Claude participates**. Some Slack channels can't store any reply mode at all, and a channel stored under an Enterprise Grid's ID can be among them. Such a channel keeps whichever mode people choose in Slack.

In the Claude Tag API, which is in beta and limited to Claude Enterprise organizations, sending any non-`null` reply mode to a channel that can't store one returns `400`. If this channel is one of them, leave `reply_mode` out of your requests for it and have someone choose the mode in Slack.